`/mnt/memory/` can hold a leftover store directory when a self-hosted Claude Managed Agents (beta) worker is killed before its teardown, the step that normally removes that directory. On a long-lived host, delete the leftover before the next session that attaches the same memory store. Edits inside it that had not synced are lost. A sandbox used for a single session and then discarded requires no cleanup.